**Q: Streaming a beta message in Rust: separate endpoint? Separate params?**

It is a separate method with the same endpoint and the same params type. In the Anthropic Rust SDK, `client.beta().messages()` has both `create` and `create_stream`. Each takes `MessageCreateParams`, and each sends `POST /v1/messages`.

They differ in what you receive after awaiting the call. `create` gives you one `BetaMessage`. `create_stream` gives you an `EventStream<BetaMessageStreamEvent>`, a stream whose items are message events.

```text
create(MessageCreateParams)         POST /v1/messages  -> BetaMessage
create_stream(MessageCreateParams)  POST /v1/messages  -> EventStream<BetaMessageStreamEvent>
```

Pick `create` when you want the response as a single value and `create_stream` when you want to handle it as events.